A graduate student, Lucía, is prototyping a Rust program that asks Claude to label interview transcripts. Each morning she copies a key from a note into her terminal, and she would like to sign in once instead.

Anthropic's command-line tool, `ant`, fits this need:

```sh
ant auth login
```

By default the command saves her login to the active profile. The Anthropic Rust SDK's `build` method uses the active profile as the last fallback in its credential search, so her program needs no credential in its code.

For the saved login to be chosen, `ANTHROPIC_API_KEY` and `ANTHROPIC_AUTH_TOKEN` must both be unset. The earlier steps, a profile named by `ANTHROPIC_PROFILE` and a workload identity from environment variables, must not supply a credential first. She also must not set a credential on the builder or an `authorization`, `api-key` or `x-api-key` header, because those skip the search.